Competitive analysis sometimes calls for a list of acquisitions, a comparison of bull, base and bear scenarios, or a consistent layout for a slide. Anthropic's Market Researcher agent plugin has a template for each of these three outputs, and none of them appears in the main SKILL.md file of its competitive-analysis skill. They are kept separately in that skill's `references/schemas.md`, which can be found in the anthropics/financial-services repository on GitHub.